A family office analyst is looking at a loss-making exporter that borrows heavily. He wonders which money problems and which wider economic forces a thorough write-up ought to examine.

Step 6 (Risk Assessment) of Task 1 (Company Research) in Anthropic's initiating-coverage skill names them. The skill is part of the equity-research plugin in the financial-services GitHub repository.

Under financial risks it lists profitability timeline, funding requirements, debt levels and covenants, and cash burn rate if the company is unprofitable. Under macroeconomic risks it lists economic sensitivity (cyclical vs. defensive), interest rate sensitivity, foreign exchange exposure, and geopolitical factors.

Because his exporter loses money, the condition on cash burn rate is met. Its borrowing points to debt levels and covenants, and its exports point to foreign exchange exposure. Each of the two categories calls for 2-3 risks, described in 50-100 words apiece.